**Design note for Team and Enterprise admins: two control points for Cowork network traffic**

An admin planning outbound access for Cowork is dealing with two kinds of traffic, governed in two places.

*Shell commands.* When a Cowork task runs on a member's computer, its shell commands run in a virtual machine (VM). Their access is set once for the whole organization in **Organization settings > Capabilities**. The labels differ from those on individual plans: **Allow network egress** corresponds to **Use the internet while making files**, **Domain allowlist** to **Which sites to allow**, and **Additional allowed domains** to **Add a website**. The widest choice, **Domain allowlist** set to **All domains** (**Any website** on individual plans), lets commands reach any host, except where the organization applied the HIPAA configuration.

*Connectors and extensions.* These are managed on another page, **Organization settings > Connectors**, which covers both connectors and desktop extensions. The allowlist on the Capabilities page doesn't apply to connectors, desktop extensions or local Model Context Protocol (MCP) servers, so listing a service's domain in **Additional allowed domains** has no effect on what they can reach.

*The overlap.* MCP servers added by a plugin, the plugin's connectors included, usually sit outside the VM as well. In some setups, for example when the organization turns on the `requireCoworkFullVmSandbox` managed setting, Claude might start them in the VM or contact them from it. That traffic then follows the network settings, and a host that isn't allowed gets blocked. An admin who enables the setting should check that the hosts plugin servers need are allowed. Where the organization deploys Claude Desktop with its own model provider, Claude Desktop ignores `requireCoworkFullVmSandbox`.